For a tabletop game's story generator, a developer wants to archive the raw text of Claude's replies and adds a middleware to the Anthropic PHP SDK client that reads each response body after `$next` returns. Middleware is code that runs around every HTTP request, and the SDK still has to decode the response once the chain finishes.

Reading the body therefore comes with a duty. The middleware must either rewind the body after reading it or return `$response->withBody(...)` with a new body, so that the SDK can still decode it. The generator also streams long scenes with `createStream`, and those responses need different handling: a streaming body can't be rewound, so the middleware must pass it through unread.